# Pairing session: reading the `shown` helper in TypeScript

Two engineers are reading an approval callback for the beta browser toolset in the Claude TypeScript SDK. The callback, `confirm`, decides whether a browser call runs.

```typescript
const shown = (value: unknown): string =>
  JSON.stringify(value, null, 2).replace(
    /[^\n\x20-\x7e]/g,
    (match) => `\\u${match.charCodeAt(0).toString(16).padStart(4, "0")}`
  );
```

**Mei:** Why not print the input directly?

**Tomas:** The approver has to see the member, the page's URL and the call's input. The last two can contain text from the page, so anything outside printable ASCII gets escaped before display.

**Mei:** What does the pattern match?

**Tomas:** Any character that is neither a newline nor in the range `\x20` to `\x7e`. Each match becomes `\u` plus its character code in four hex digits, so `é` appears as `\u00e9`. Newlines survive, which keeps the indentation from `JSON.stringify(value, null, 2)` readable. Python gets its escaping from `json.dumps(value, ensure_ascii=True, indent=2)`.

**Mei:** Where do the values come from?

**Tomas:** From the `BetaConfirmContext` argument, a type in `@anthropic-ai/sdk/helpers/beta/toolsets`:

```typescript
const name = ctx.member;
if (!GATED.has(name)) {
  return true;
}
const detail = shown(ctx.input);
const page = ctx.tabURL;
const where = page ? shown(page) : "a tab with no URL";
const question = `Allow ${name} on ${where}?\n${detail}`;
```

We pass `ctx.input` straight in, where Python would call `context.input.to_dict()`. The `where` line handles a tab without a URL, and `question` goes to `askUser()`, which we write ourselves.

**Mei:** And `GATED` is `new Set(["javascript_exec", "file_upload"])`, so all other members pass?

**Tomas:** Yes, and that includes a `navigate` to a `javascript:` URL. The name check approves it, so the driver must refuse those URLs. Our URL policy rejects them before `confirm` runs.